Thousands of customers worldwide generated so many renewal updates at Asana that staying current was impossible unless one dedicated person did the tedious job of synthesizing them. The result was a reactive process, in which problems surfaced when leaders reported them instead of when the data first showed them, as Asana's Chief Product Officer Arnab Bose told Anthropic for a September 29, 2026 article. The updates came from customer success managers, and they fed the weekly at-risk renewals briefing formerly produced for executives by Chief Customer Officer Josh Abdulla.